How many of an eval's failed cases show that a Claude-powered app lacked the ability, and how many came from somewhere else? One aggregate rate cannot answer, because refusals, timeouts and errors in the harness or in serving all score zero just as a real capability miss does. Whenever the zeros come from more than one of these causes, the closing report of a `/claude-api hillclimb` run counts them by cause, a breakdown called the failure taxonomy.